**Keeping steps from going missing in a repeated request**

Anyone who retypes nearly the same message to Claude every few weeks can easily drop part of it. In a room-booking request, the instruction to try 10:00 and 11:00 when 9:00 is taken is the kind of step that gets forgotten. The fix is to save the message once on an MCP server and let people supply only what changes, such as the date. Claude then gets the complete text every time. A message saved this way is an MCP prompt.